**Q: Which companies tried Claude Managed Agents for Amazon Bedrock early, and on what?**

A: When Anthropic announced the public preview of Claude Managed Agents for Amazon Bedrock, it said early access customers included Above Security, Ripple, Nomura Research Institute and KnowBe4. These customers had been building and testing agents for complex, long-running work, including tasks with approval steps. Ripple, for example, described running scheduled release and post-deployment review agents. The service they used is the AWS-operated version of Claude Managed Agents, Anthropic's suite of composable APIs for building and deploying agents at scale.